**A `user` message that names a tool**

A `user` message can ask Claude for a specific tool while `tool_choice` stays at `auto` in the Messages API. This is a request and not a forced call, so it is usable on models such as Claude Sonnet 5.5 that reject forcing. In Python the message looks like this:

```python
messages=[
    {
        "role": "user",
        "content": "What's the weather like in London? Use the get_weather tool in your response.",
    }
]
```

Claude might answer without making the call. The application therefore has to inspect the response for a `tool_use` block, the content block that carries a tool call.